**I've written plenty of CLIs for humans. Does `--help` matter when an agent is the one calling my skill's script, and how long should it be?**

It matters a great deal: `--help` output is the primary way an agent learns the interface of a script bundled in an Agent Skill. Include a brief description, the available flags and usage examples:

```
Usage: scripts/process.py [OPTIONS] INPUT_FILE

Process input data and produce a summary report.

Options:
  --format FORMAT    Output format: json, csv, table (default: json)
  --output FILE      Write output to FILE instead of stdout
  --verbose          Print progress to stderr

Examples:
  scripts/process.py data.csv
  scripts/process.py --format csv --output report.csv data.csv
```

Keep the text concise. Whatever `--help` prints enters the agent's context window and sits there alongside everything else the agent is working with.